**Reading articles and documentation as plain text with the Claude API browser toolset**

For text-heavy pages such as documentation and articles, the Claude API's beta browser toolset offers an action that hands back the visible text of the page in plain form and gives priority to article content. No input field is required; the only one defined is an optional `tab_id`. The action is `get_page_text`, with input type `BetaBrowserGetPageTextInput`.

```json
{
  "type": "tool_use",
  "id": "example_id_7",
  "input": {},
  "name": "get_page_text",
  "toolset_name": "browser"
}
```